**I'm new to our in-house legal team and we've just started using Anthropic's legal plugin. After `/legal-response` drafts a reply, does it tell me what I'm supposed to do next?**

It does, in the last part of its output. The `/legal-response` skill in Anthropic's Legal Productivity Plugin, which drafts replies to common legal inquiries from configured templates, ends its format with a section called "Follow-Up Actions". That section is a numbered list with three kinds of item:

```
### Follow-Up Actions
1. [Post-send actions]
2. [Calendar reminders to set]
3. [Tracking or logging requirements]
```

The first entry covers what to do once the response has gone out, the second names the calendar reminders to set, and the third records what has to be tracked or logged.